**Choosing how to connect Claude to an MCP server**

Two questions settle the choice: where the Model Context Protocol (MCP) server runs, and what is needed from it. A server running locally, a need for prompts or resources, or a wish to manage the connection more closely all point to the Anthropic Python SDK's MCP helpers in `anthropic.lib.tools.mcp`, which need Python 3.10+ and `pip install anthropic[mcp]`.

When the server is remote, reachable by URL, and only its tools matter, Claude can connect to it directly through the Claude API's `mcp_servers` parameter.